**Three causes behind a waiting agent**

A stopped agent in Claude Managed Agents (beta) is waiting for one of three things: more work, an answer to a tool call, or a change to its budget. The client doesn't have to guess which. The session stream delivers a `session.status_idle` event, and `stop_reason.type` on that event names the cause. A turn that ended shows `end_turn`, a pending custom tool call or confirmation request shows `requires_action`, and a spent budget shows `budget_reached`.